The default rule for special-case upgrade work in self-hosted Claude Managed Agents has two parts. The first is about timing: the extra work is done while the old release is still running. The second is about location: settings are changed only in the new release's files. Special cases are the particular Kubernetes, Docker Compose, database, sign-in, and network setups that need more than the ordinary upgrade. The rule is a default, so the instructions for an individual case take priority when they say otherwise.